The Model Context Protocol (MCP) specification once used a second, softer-sounding label next to "deprecated" for features on their way out. Under the feature lifecycle policy of SEP-2596, created on 2026-04-17, anything that carried this label counts as Deprecated, meaning still specified but scheduled for removal. The label in question is "soft-deprecated", and the policy retires it as a term.